A budget manager, Farid, wants to give each employee a monthly allowance for asking Claude in Slack and to charge the costs back by person.

Claude Tag, Claude working in Slack channels, can't cap spend per user. Limits are per organization and per channel, and channel and group direct message (DM) work bill to the organization's usage balance. The exception is one-to-one DMs from people who haven't connected a Claude account, which have a built-in per-person limit.

Billing back by user is possible on an Enterprise plan: Farid pulls per-user rows from the Analytics API's cost endpoint, grouped by `claude_tag_user_id`. For caps, he can structure channels so that each maps to a team, and per-channel limits on the Usage page then act as team budgets.